**Q: I'm only uploading CSV exports to the ad-manager skill. How do changes work for me?**

In CSV mode, the ad-manager skill in Anthropic's small-business plugin keeps the same approval blocks (the dollars-first summary of each change), the same dollar figures and the same one-change-at-a-time discipline. The only difference, according to its Change Playbook, is the last line: a click path replaces "Proceed?". The playbook's example is:

```
To make this change:
  1. Ads Manager, Campaigns tab
  2. Click "Spring Tune-Up"
  3. Edit, then Budget
  4. Change Daily Budget from USD 60.00 to USD 75.00
  5. Publish
```

After giving those steps, Claude is told to offer to check back in two weeks and read your next export.